# Capacity planning for an Inference hooks endpoint

How big can a request get? For an Inference hooks AI security server, the HTTPS service that a Claude Enterprise organization runs to return allow or deny verdicts, the answer determines how every layer in front of the application must be configured.

**What fills the body.** A prompt frame carries the conversation up to the current model call: message text, tool calls and their results, text extracted from attachments, and earlier turns. System prompts, tool definitions, Claude's hidden reasoning and raw file bytes are left out; a file's bytes can appear only in a file frame. Even so, Anthropic does not truncate transcripts, so a long conversation with large attachments becomes a large JSON document.

**The numbers to plan around.**

| Figure | Size |
| --- | --- |
| Protocol maximum | 64 MiB |
| Typical ceiling in practice, set by the model's context window | about 10 MB |
| nginx `client_max_body_size` default | 1 MB |
| Express `express.json()` default | 100 kB |

Both defaults sit far below the practical ceiling and the protocol maximum. A server behind an unmodified nginx proxy, or an Express app parsing JSON with default settings, refuses bodies that the protocol allows.

**What a refusal costs.** Anthropic counts a rejected body as a webhook failure. If the organization's failure handling is **Allow the request**, the oversized prompt goes on to the model without your server having inspected it.

**Plan.** List every proxy and body parser between the internet and your verdict code, and set each one to accept bodies up to 64 MiB.